**I'm fairly new to agents and I learn best from watching something get built. Does "Claude in Microsoft Foundry: Tool Integrations in Practice" show a real build, and if so, what does the agent do?**

It does include a build, using Claude in Microsoft Foundry hosted on Azure. The agent uses tool search to pick the right tool for the job. It also searches the web and pulls in a document. To reach something outside itself, it calls an external tool through the MCP connector. The result it returns is shaped with structured outputs. That one agent brings several of the tool integrations together in a single workflow built from scratch.